In the tax-season-organizer skill's year-end 1099 example, from Anthropic's Small Business plugin, the first step collects contractor payments for the 2024 calendar year. QuickBooks supplies a table for Jan 1 – Dec 31, 2024 with four columns: vendor, total paid, 1099 eligibility, and whether a tax identification number (EIN/SSN) is on file. PayPal supplies the goods & services payments sent during 2024, listed by recipient and total. Stripe is marked "not connected — skipped," so it contributes no data.